**Q: Setting up Claude on Microsoft Foundry. What goes in my request to identify the model, and whose retirement dates apply?**

Send the deployment name. On Microsoft Foundry that name is what the request carries, and deployments default to the Claude API model ID, or to the alias where one exists. A Claude Opus 5.6 deployment left at its default is therefore called with `claude-opus-5-6`. If your deployment has been named something else, your requests use that name.

For retirement, Foundry follows the Claude API lifecycle schedule. This differs from Amazon Bedrock and Claude Models on Google Cloud (Google managed), each of which sets its own lifecycle dates.